Three AWS keys are on the shortlist for a wine-pairing app, and its developer must pick one to encrypt the app's Claude workspace. The first sits in a sibling AWS account, the second lives in a different region from the workspace, and the third was switched off last spring.

None of them qualifies as it stands. A customer-managed encryption key (CMEK) on Claude Platform on AWS must meet four conditions: it is enabled, it is single-Region, it belongs to the same AWS account as the workspace, and it is in the same region as the workspace. The first two keys fail on location. The third could work once it is enabled, provided that it also satisfies the other three conditions. Checking beforehand pays off, because Claude Platform on AWS has no **Verify** step and reveals a mismatch only at attach time.